`unwrap`, `poller` and `handleItem` are the three TypeScript SDK calls behind a webhook-driven worker for a Claude Managed Agents self-hosted sandbox. `client.beta.webhooks.unwrap` verifies and parses the delivery. `client.beta.environments.work.poller` claims work without blocking and stops at an empty queue. `handleItem`, called on the worker, services one claimed item, with `work.secret` supplied as `workSecret`.

```typescript
client.beta.webhooks.unwrap(body, {headers})

client.beta.environments.work.poller({environmentId, environmentKey, blockMs: null, reclaimOlderThanMs: 2000, drain: true, autoStop: false})

client.beta.environments.work.worker({workdir}).handleItem({workId, environmentId, sessionId, environmentKey, workSecret: work.secret})
```